**Three ways generated code can fail a prompt evaluation**

Suppose a model is asked for Python, JSON or a regex. It might wrap the code in explanatory text instead of returning the requested code type alone. The code might not parse as the language it was meant to be. Or the answer might be inaccurate or miss the actual request. The prompt evaluation in the Claude Academy course "Claude with Google Cloud's Vertex AI" has one criterion for each failure, named Format, Valid Syntax and Task Following, in that order.